Fact-checking, policy analysis and following the statements and proposals of an elected representative are tasks that draw on government records, as are legal and regulatory research and research into procurement and property. One open data service gives exactly these as its typical uses in its Claude marketplace listing, and that service is Twinkle Hub.